**Repeating the same instruction every morning**

Elena, a QA engineer, keeps telling Claude which test database to use, and each new session starts without it. Her operator copied memory files into `~/.claude/projects/` on the runner host, which changed nothing.

Outside Claude Tag sessions, a Claude Code session in a self-hosted environment (public beta on Team and Enterprise plans) runs with auto memory off by default. The workaround can't help either. The runner seeds each session from a snapshot of the host's `~/.claude/` that leaves out `projects/`, the directory under which auto memory's default storage lives. Files placed there aren't seeded into sessions and don't turn auto memory on.

Instructions that should carry across sessions belong in `CLAUDE.md`. Elena can commit the database note to the repository's `CLAUDE.md`, or the operator can add it to the `CLAUDE.md` in the runner image. An edit on a running host needs a runner restart.